`disable-model-invocation: true` is a frontmatter setting that stops Claude from invoking a Claude Code skill on its own, leaving manual invocation only. Add it to the YAML frontmatter of the skill's `SKILL.md`:

```yaml
disable-model-invocation: true
```

It is one of two fixes for a skill that triggers too often. The other is to make the skill's description more specific, which suits a skill that Claude should still use automatically on the right requests.